**Putting a hard limit on an unattended agent run**

An agent left to work overnight can be kept from spending indefinitely. Claude Managed Agents (beta) prices a session's consumption continuously at public list rates and can stop issuing model requests once that figure, the list cost, reaches a limit of your choosing. Expect the closing total to land slightly past the limit at times, since the request underway when the line is crossed still completes. The limit is set through the optional `budget` field at session creation.